Long intake forms make Hiro, a part-time law student who drives deliveries, skim and guess, and he has ended up with schedules built on answers he never thought through. He wants a chance to see a plan before it is fixed.

In the Law Student plugin of Anthropic's claude-for-legal repository, the `study-plan` skill tells Claude to ask for inputs one at a time and wait for each answer, instead of bulking all the questions into one prompt and moving on. The inputs are the exam date, the subjects to cover, the strongest and weakest subjects, realistic hours per week, life context, preferred study methods and days off per week.

A confirmation step comes before anything is written. The skill has Claude summarize the plan in prose, confirm it with the student and adjust it based on the answer, so Hiro can correct it first.